**What role do our buckets play in getting Cyber Verification Program access on Google Cloud's Agent Platform? Are they just storage?**

Access depends on them. With Enterprise Frontier Safeguards (EFS, in beta) on Google Cloud's Agent Platform, a request that EFS covers gets Cyber Verification Program access once encrypted copies of its prompt and response go to your buckets.

Three things must already be in place on Claude Models on Google Cloud (Google managed): the buckets are set up, the project is opted in to EFS, and the program is on for the project. The setup guide from your Anthropic account team covers the first two. Setting up the buckets doesn't opt the project in. A project can skip the opt-in if your organization has a data retention exemption covering the program.